**How does the sandbox Helm chart for self-hosted Claude Managed Agents know what kind of cluster it's on? We have one on EKS, one on AKS, and a bare-metal one.**

You tell it through `platform` in `cma-values.yaml`. Use `eks` for the Amazon EKS cluster, `aks` for Azure Kubernetes Service, and `generic` for the bare-metal one, since `generic` covers any other non-GKE cluster.

All three share two prerequisites: the upstream Agent Sandbox controller with its extensions, and a network plugin that enforces NetworkPolicy. The `generic` cluster also needs a RuntimeClass for gVisor or another sandboxed runtime, with its name in `runtimeClass.name`. EKS and AKS have node requirements of their own: a node group with gVisor's `runsc` on EKS, and a node pool with Pod Sandboxing on AKS.